**A chart-reading agent that stops with no error**

Priya builds a service that answers questions about financial charts. Occasionally a long, zoom-heavy run returns early with the work unfinished.

She should check `stop_reason`. The Claude API can pause a very long turn server-side and report `"pause_turn"`. As of the Claude Cookbook zoom-tool recipe (published November 22, 2025), the Python SDK's `tool_runner`, the beta helper that executes tool calls in a loop, did not resume these turns itself. Her code has to replay the transcript so far, append the paused assistant message, and start a new runner. The recipe allows five passes through that loop. Below, `zoom` is her tool function and `messages` is the opening conversation.

```python
for _reentry in range(5):
    runner = client.beta.messages.tool_runner(
        model=model,
        max_tokens=8192,
        tools=[zoom],
        messages=messages,
        max_iterations=20,
    )
    final = runner.until_done()
    if final.stop_reason != "pause_turn":
        break
    snapshot = {}
    runner.set_messages_params(lambda params, _out=snapshot: (_out.update(params), params)[1])
    messages = [*snapshot["messages"], {"role": "assistant", "content": final.content}]
```